# The session scratchpad in Claude Code

Much of what Claude produces while working on a task isn't meant for your repository. It might write a throwaway script to inspect some data, store an intermediate result between steps, or draft text that it will revise. Claude Code gives each session its own directory for this material, called the scratchpad. Claude puts temporary files there rather than in `/tmp`, and it can create, edit and read them without raising a permission prompt. When Claude reports that it saved something "to the scratchpad", this is the directory it means.

## Where it lives

The scratchpad is created inside Claude Code's temp directory, whose location depends on the platform:

| Platform | Temp directory |
| - | - |
| macOS | `/private/tmp/claude-<uid>/` |
| Linux | `/tmp/claude-<uid>/` |
| Linux with `$TMPDIR` set | `$TMPDIR/claude-<uid>/` |
| Windows | `%TEMP%\claude\` |

The `CLAUDE_CODE_TMPDIR` environment variable moves the temp directory elsewhere.

## When it exists

Not every session receives a scratchpad. Three conditions must hold together:

1. You're signed in with a claude.ai account. Authenticating with an API key doesn't qualify.
2. The session goes through the Anthropic API. Sessions on Amazon Bedrock, Google Cloud's Agent Platform or Microsoft Foundry have no scratchpad.
3. The `enableArtifact` setting isn't `false`.

Two teammates working in the same repository can therefore see different behavior. One who signs in with a claude.ai account on the Anthropic API, with `enableArtifact` not set to `false`, has a scratchpad, while one whose sessions run on Amazon Bedrock does not.